A DevOps agent built on the Claude API suddenly fails a test case that it passed last week. The results file holds only a case ID and a 0. To learn what happened, the developer would have to pay for another run and hope that the failure repeats.

The remedy is to save full trajectories, meaning the complete record of each trial. For every case and every repetition, the eval stores each message, each tool call and its result, and each error. It also stores the grader's own inputs and outputs.

With that record, a surprising score can be traced to either a fact about the model or a bug in the eval, without re-running anything. The developer can see whether the agent chose badly, a tool broke, or the grader misjudged. Saving trajectories is the single highest-leverage habit for a debuggable eval.